makebox-ghl-api is a skill in MakeBox for GoHighLevel, a Claude marketplace plugin that connects the GoHighLevel CRM to Claude through MakeBox MCP. The skill looks up a GoHighLevel capability in the MakeBox MCP catalog. It then selects a registered tool for that capability, along with the tool's current schema and restrictions.